At an events agency, a staff member has moved to another account, and her open Zoom to-do items need to pass to a colleague. The office's developer wants to see who is responsible for each item, add the new person and take the old one off.

The Zoom Tasks API handles this with three Assignee operations, listed in the Tasks reference of the partner-built Zoom plugin in Anthropic's knowledge-work-plugins repository:

```
GET    /tasks/items/{taskId}/assignees
POST   /tasks/items/{taskId}/assignees
DELETE /tasks/items/{taskId}/assignees/{userId}
```

The GET call, operation ID `GetAssigneesOfATask`, gets a task's assignees. The POST call, `addTasksAssignees`, adds assignees to the task. The DELETE call, `removeTaskAssignee`, removes an assignee and needs that person's `{userId}` in the path. The operation IDs differ in capitalization, so he should copy them exactly.